**From agent to session: the two calls behind Managed Agents in Go**

Claude Managed Agents separates the definition of an agent from the act of running it. In the Anthropic Go SDK, where these calls sit under `client.Beta`, the smallest working flow therefore has two steps. `client.Beta.Agents.New` creates an agent, a reusable and versioned object. `client.Beta.Sessions.New` then starts a session, which points at that agent and at an environment created earlier.

```go
agent, err := client.Beta.Agents.New(ctx, anthropic.BetaAgentNewParams{
    Name: "Coding Assistant",
    Model: anthropic.BetaManagedAgentsModelConfigParams{
        ID: "claude-opus-5-6",
    },
    System: anthropic.String("You are a helpful coding assistant."),
})
if err != nil {
    panic(err)
}

session, err := client.Beta.Sessions.New(ctx, anthropic.BetaSessionNewParams{
    Agent:         anthropic.BetaSessionNewParamsAgentUnion{OfString: anthropic.String(agent.ID)},
    EnvironmentID: environment.ID,
    Title:         anthropic.String("Quickstart session"),
})
if err != nil {
    panic(err)
}
```

The fields of `anthropic.BetaAgentNewParams` take different shapes. `Name` is an ordinary Go string. `System`, the system prompt, is wrapped in `anthropic.String(...)`. `Model` is a config struct, `anthropic.BetaManagedAgentsModelConfigParams`, and the model name goes in its `ID` field instead of directly on the agent. A `Tools` field, omitted above for brevity, accepts a `[]anthropic.BetaAgentNewParamsToolUnion` slice.

The session parameters in `anthropic.BetaSessionNewParams` are about where and what to run. `Agent` identifies the agent, `EnvironmentID` carries the ID of an existing environment (here the `environment` value came from an earlier `client.Beta.Environments.New` call), and `Title` labels the session through `anthropic.String`.

Each call hands back two values, a result and an `err`. The first error has to be checked before `agent.ID` is read, and the second before the session is used.